The eval-audit-and-sweep guide holds that a parameter sweep is only meaningful if every cell, meaning each model and parameter combination, sees the same tasks under the same conditions. It therefore pins a seed or an explicit task-ID list, and fixes any simulated-user or judge model across all cells. When adding trials, it varies the seed, but only after reading the harness source to confirm that the seed perturbs sampling randomness and not task selection. If task selection does depend on the seed, the seed stays fixed and the harness's own `--num-trials` is used instead.